# Five wrong assumptions about replacing a Claude Platform workspace key

A workspace key is the legacy kind of Developer API key. It belongs to a workspace and acts as no person or service account. These assumptions come up when teams phase it out.

**"The replacement is always another key."** The choice turns on where the code runs, and two of the three cases lead elsewhere. A workload with an identity provider uses Workload Identity Federation, code on your own computer uses CLI sign-in, and only the remaining code takes a personal or service account key.

**"A production workload needs a long-lived secret."** If the workload has an identity provider, it doesn't. Workload Identity Federation is the replacement there, and it works with no long-lived key.

**"Scripts on my laptop should get a new key in place of the old one."** For code that you run on your own computer, the replacement for a workspace key is signing in with the CLI.

**"When I do need a key, the Admin API can hand me one."** Its key management endpoints never return a Developer API key's secret. Create the key on the API keys page in the Claude Console, at `platform.claude.com/keys/api-keys`. Link it to yourself for a tool that only you run, or ask an organization admin for a service account key if the workload is shared or unattended.

**"Every Claude key is made in the Claude Console."** Claude Platform on AWS is the exception. It has its own API keys, and the AWS Console is where you create them.